**Pulling container images in a Claude Code cloud session**

To pull an image, a Claude Code cloud session must be able to reach its registry. The registries at ghcr.io, public.ecr.aws, mcr.microsoft.com, gcr.io and `*.gcr.io` are reachable in a new environment, as are the Docker hosts hub.docker.com, registry-1.docker.io, auth.docker.io and download.docker.com. Their access comes from the default allowed domains, which apply when **Allow package managers** is checked under the **Limited** level. If the unified HIPAA configuration is applied to the organization, check its rules for which domains sessions can reach.